Ferry crews radio the operations desk around the clock, and the desk asks Claude about vessel schedules held on an internal server. The developer who runs that connection is hunting for a quiet hour to swap its certificate, assuming that the swap means downtime and a stored credential.

The connection is a Claude Enterprise MCP tunnel, installed with the setup token option. With that option, and with the "Your own CA" option, no maintenance window is needed. A renewal job runs daily, and when the server certificate has 30 days or less left, it signs a new one with that install's certificate authority (CA). It uses no token, makes no API call, and doesn't require restarting the install's proxy.

The developer's remaining task is to check, for each install, that renewal runs. Installs on the "Your own server certificate" option are different: there, you renew the certificate yourself.